**Why an Admin can run smart reports but not turn them on**

In a Claude Enterprise organization, an Admin or a member whose custom role has Analytics view access can create and view analyses of team usage, as can Owners and Primary Owners. Switching the capability on for the organization is narrower: only a Primary Owner or Owner can do it. The feature, called smart reports, starts out off, so an Admin who wants one needs an Owner or Primary Owner to enable it first.